Asked for an inventory during an incident, a developer at a fitness-class marketplace looked only at the deployments that were running and took one reading per cluster. Her list came up short against what the administrator saw.

She was listing the certificate authorities (CAs) in use on a Claude Enterprise MCP tunnel, the first step of the tunnel check in a compromise response. That list needs the CA fingerprint of every install (each deployment of the tunnel stack) of the tunnel. An install that is stopped still counts. Two installs on the same cluster or host count separately, and each gets its fingerprint printed.

One arrangement brings no new CA: a host added to an install uses the CA of its first host. With the stopped and co-located installs included, the Owner can compare the list with **Certificates**.